Imagine a customer who both holds the bucket and sends Claude requests through a business's product. The business adds a system prompt, tool definitions and tool results to those requests. That customer might infer any of this text, and it can happen without a Safety Case, the kind of record the customer's team reviews. The business should therefore put no secrets there. This holds even though Enterprise Frontier Safeguards (EFS) stores the business's prompts and instructions encrypted, as Sealed Safety Data that the customer's team can't read.